**A conversation at the whiteboard about upgrading a desktop agent**

*Priya maintains an agent that uses computer use, the tool that lets Claude control a desktop. Tomas is reviewing her upgrade.*

**Priya:** I changed the model to Claude Opus 5.5. The Amazon Bedrock deployment ran fine and the Claude API one returned a 400.

**Tomas:** Which tool are you declaring?

**Priya:** `computer_20251124`, as before.

**Tomas:** That explains both results. On the Claude API and Google Cloud, Claude Opus 5.5 accepts only the computer toolset, and Claude Sonnet 5.5 is the same. Bedrock still accepts `computer_20251124` for those two.

**Priya:** Could I just move everything to Bedrock?

**Tomas:** It would hold for a few models. Bedrock takes that tool for Claude Opus 5.5, Claude Sonnet 5.5, Claude Fable 5.2 and Claude Mythos 5.2. On Claude Opus 5.6 or Claude Sonnet 5.6, the earlier tools return a 400 on Bedrock too.

**Priya:** Then show me the new declaration.

**Tomas:** In Python it's this:

```python
tools=[{"type": "computer_toolset_20260801"}]
```

The toolset is generally available, so it needs no beta header. Leave out `name`, `display_width_px` and `display_height_px`, since the entry takes none of them.

**Priya:** So it's a one-line fix.

**Tomas:** Not quite. For Claude Opus 5.5 it's a breaking change to the request and also to your agent loop, the part that runs actions and sends results.

**Priya:** How do I try that without changing model and tool at once?

**Tomas:** Use Claude Opus 5. It accepts both forms, so you can test the request and loop changes there and move to Claude Opus 5.5 afterwards.